**Who decides which recordings get a second listen**

A birdwatching app has agents review written notes on thousands of field recordings, then send doubtful identifications to a specialist agent. The developer expected the main agent to read each first-pass answer and make that call, and is drafting instructions for a long back-and-forth.

In a Claude Managed Agents workflow run (beta), that decision sits elsewhere. A workflow is a program that the session's agent writes to run many agents. Each agent in the run returns its result to that program, not to the agent that the session runs.

The program therefore takes the next step by itself. It determines which agents run next and writes their prompts. For the app, the program receives a doubtful identification, chooses to run the specialist, and composes the specialist's prompt without routing the result through the main agent.